**Which options can't be combined with `max_tokens: 0`?**

Four settings make the Claude API reject a zero-token request with an `invalid_request_error`:

- streaming, `stream: true`
- extended thinking, `thinking.type: "enabled"`
- structured outputs, `output_config.format`
- a `tool_choice` of `{"type": "tool", ...}` or `{"type": "any"}`

A `max_tokens: 0` request exists to pre-warm the prompt cache, meaning it loads a prefix such as a system prompt and returns with an empty `content` array. Each setting in the list implies that some output will be produced, and a budget of zero tokens cannot produce any. One of them is enough to trigger the error. Separately, `max_tokens: 0` is also refused inside a Message Batches request.